Every model call at a sheet-music retailer passes through an in-house proxy, and the developer wants the store's repertoire-finding agent to go through it too while still browsing the web and replying quickly. In self-hosted Claude Managed Agents, that setup is `inference.provider` set to `gateway`, meaning your own model gateway, and the gateway's `format` setting decides what works.

With the `anthropic-messages` format, `web_search` and `web_fetch` are available once web tools are on, and the server accepts fast mode by default for Claude Fable 5.2, Claude Opus 5.5 and Claude Opus 5. With any other format, agents run without both web tools and get no error. Fast mode also stays off unless `fast_supported` is `true` for a model that the provider serves in fast mode.

Whatever the format, omit `async_tools` (`asyncTools` in Java and PHP, `AsyncTools` in C# and Go) when creating a session.